Autonomous, asynchronous coding agents have a single user turn, whereas interactive, synchronous coding agents have multiple user turns. Claude Opus 4.8's token usage and behavior can differ between these two styles. The model tends to use more tokens in the interactive style, and the primary reason is that it reasons more after user turns.